Controlling the policy of a Zoom Phone shared line group (SLG) relies on four granular OAuth scopes, each finished with `:admin` or `:master`. Adding a policy setting takes `phone:write:shared_line_group_policy`, and getting the policy takes `phone:read:shared_line_group_policy`. One scope, `phone:update:shared_line_group_policy`, covers updates to either the policy or an SLG policy setting, while deleting an SLG policy setting takes `phone:delete:shared_line_group_policy`. The mapping is given in `granular-scopes.md`, part of the Zoom plugin in anthropics/knowledge-work-plugins.